Luis leads birdwatching tours and uses Claude to draft short notes for his guests. His daughter went into his iPhone's Settings and assigned a button to launch the app, then left for the weekend without telling him how to trigger it. He has been giving it short presses on the trail and wondering whether she finished the job.

She had set the Action button to the control named "Open Claude," which is done in the Settings app under "Action Button," then "Controls," then "Choose a Control..." Once that control is selected, the gesture is Hold to Open: Luis holds the Action button to access Claude for iOS. If he wants to confirm her work, he can return to the "Action Button" settings and look for "Open Claude." This feature is available on iOS 18 and above.